**I've been regex-matching the `explanation` text on Claude API refusals to route them. When it's null, should I wait for it to fill in?**

No to the regex, and no to waiting. When the Claude Messages API returns `stop_reason: "refusal"`, its `stop_details` object has two descriptive fields with separate jobs. `explanation` is text meant for display, so leave it unparsed. `category` is the field intended for your program logic, and your handling should tolerate category values it has never seen instead of failing on them.

If a refusal doesn't correspond to any named category, `category` and `explanation` both come back as `null`. Nothing arrives later to replace them: that `null` is the final answer, so give your routing a branch for it.